**Q: What goes inside `find_one_by` on `anthropic_beta_bedrock_memory`?**

`find_one_by` is an optional nested attribute of that data source in the Anthropic Terraform provider, and it takes three fields, all optional: `depth`, `path_prefix` and `view`. `path_prefix` restricts results to memories whose path starts with the prefix, and `depth` sets how far below that prefix to list.

The nested `view` field accepts "basic" or "full" and decides whether each memory in the response includes `content`. It defaults to `basic`, which sets `content` to `null`. With `full`, a page holds at most 20 items.

```hcl
data "anthropic_beta_bedrock_memory" "example" {
  memory_store_id = "memstore_..."

  find_one_by = {
    path_prefix = "/notes/"
    depth       = 1
    view        = "full"
  }
}
```